`~/.claude/channels/discord/access.json` holds all access state for the Claude Code Discord plugin, which links a Discord bot to Claude Code through an MCP server. The plugin's `/discord:access` skill commands work by editing this file. Since the server reads the file again each time a message comes in, an edit takes effect with no restart. Static mode, set with `DISCORD_ACCESS_MODE=static`, is the exception: it pins the config to what was on disk at boot.